**Architecture decision record: attribution for the gardening advice service**

*Context.* The service retrieves articles from our horticulture archive and has Claude answer from them, a pattern called RAG (Retrieval-Augmented Generation). Editors want each answer to credit the articles it used.

*Decision.* We adopt search result content blocks on the Claude Messages API. They give answers natural citations to our own documents, in the style of web search citations, and every citation repeats the `source` and `title` that we supply.

*Delivery.* The Messages API offers two paths and we use both. Seasonal articles are fetched ahead of time and cached, so they go directly into the user message as `search_result` blocks. Open-ended questions need a lookup at runtime, so a custom tool returns `search_result` blocks in its tool result.

*Hosting.* The feature's status is stable everywhere it is offered: Claude API, Amazon Bedrock, Amazon Bedrock (bedrock-runtime), Claude Platform on AWS, Claude Models on Google Cloud in both Anthropic-managed and Google-managed forms, and Microsoft Foundry. It is eligible for zero data retention (ZDR), though restrictions apply to Covered Models.

*Model choices.* Supported models, grouped by family:

| Family | Model IDs |
| --- | --- |
| Opus | claude-opus-4-5-20251101, claude-opus-4-6, claude-opus-4-7, claude-opus-4-8, claude-opus-5, claude-opus-5-5, claude-opus-5-6 |
| Sonnet | claude-sonnet-4-6, claude-sonnet-5, claude-sonnet-5-5, claude-sonnet-5-6 |
| Haiku | claude-haiku-4-5-20251001, claude-haiku-5-5 |
| Fable | claude-fable-5, claude-fable-5-1, claude-fable-5-2 |
| Mythos | claude-mythos-preview, claude-mythos-5, claude-mythos-5-1, claude-mythos-5-2 |

Any model switch must stay within this table.